A `MemoryPrefix` entry stands for a directory-like node in a hierarchical listing of a Claude Managed Agents memory store (public beta). `client.beta.memory_stores.memories.list` in the Python SDK returns such entries alongside `Memory` entries, which are the actual text files. A prefix has `type: "memory_prefix"` and just a `path`, so fields like `content_size_bytes` should be read only after checking `type`:

```python
for m in client.beta.memory_stores.memories.list(store.id, path_prefix="/"):
    if m.type == "memory_prefix":
        continue
    print(m.path, m.content_size_bytes)
```